To break down usage person by person in the Claude Console, for instance to review Claude Code consumption, open the Cost page or the Usage page and choose **User** under **Group by**. Only roles with visibility into every member and workspace can do this, and Admin is one such role. A **No user** label in the results marks usage with no person behind it, like that of a service account.